**Questions and answers on the conventions of the Anthropic SDK for Rust**

The answers below come from the rules in the CLAUDE.md file of anthropics/anthropic-sdk-rust, which govern the hand-written parts of the `anthropic` crate.

*How is a value constructed?*
Required inputs go to `new(required…)`, and the setters are named after the fields they set.

*What is the difference between `tools([…])` and `add_tool(…)`?*
The first replaces the list, and the second appends to it.

*What does a helper return when it sends one request?*
It returns a `Call`.

*How are streams and paginated results read?*
Streams are read with `try_next().await?`, and that includes `auto_pager()` and `pages()`. They are `Stream`s too.

*How is a stream cancelled?*
Dropping it cancels it.

*What does a trait look like when callers are expected to implement it?*
Its methods return `impl Future + Send`, so that callers write `async fn`. Its inputs come in one request or context value, which can gain fields.

*Can callers implement every trait in the crate?*
No. A trait that only this crate implements is sealed.

*How are cloud platforms organized?*
Each one is a module under `platforms` with its own `Client`, and a cargo feature gates it. The methods that it supports are listed by a maintainer in the generator's config.

*How does a user learn which cargo feature an item needs?*
The docs show the feature for each item, and features are additive.